System tasks form one group of common patterns for the Claude API's bash tool. The developer's application runs each command that Claude requests inside a bash session that it owns:

```bash
# Check resources
df -h && free -m

# Manage processes
ps aux | grep python

# Set up the environment
export PATH=$PATH:/new/path && echo $PATH
```

The third example depends on the session being persistent. Environment variables carry over between commands, so the extended `PATH` remains in effect for later tool calls in that session.